Parameter validation and approval escalation are two tool controls in Anthropic's Zero Trust for AI Agents guide. Parameter validation checks tool call arguments before execution, on both the agent side and the tool side, and rejects parameters that exceed expected ranges or contain suspicious content. Approval escalation makes high-risk tool invocations pause for human review; the system should display clear descriptions of the intended actions and log approval decisions for later forensics.